# Decision guide: waiting on work in Claude Code without watching it

Claude Code offers different mechanisms depending on what you are waiting for. `SendMessage` carries messages between Claude Code sessions, and `/goal` gives one session a goal to pursue.

**You are waiting for a second session on this machine to finish.** Use `notify_when_idle` on the cross-session `SendMessage`. Added in 2.1.236 (August 19, 2026) for macOS and Linux, it asks the other session to send a single notice the next time it goes idle. You must opt in, it fires once, and no polling is involved. It addresses sessions on the same machine.

**You are waiting on background work inside a session that has a goal.** Leave the session alone. Since 2.1.236, an idle session whose goal is parked behind long-running background work checks in by itself after 30 minutes, then 1 hour, then 2 hours. Before that release it waited for you to come back.

**You are tempted to send repeated "are you done?" messages.** Avoid it. From 2.1.236, `SendMessage` refuses additional messages up front once a rapid burst would exceed what the receiving session's inbox accepts. Earlier versions reported such messages as sent although they had been dropped. One `notify_when_idle` request replaces the repeated asking.

**You want to hand over a very large message.** Expect a refusal if it is too big. Version 2.1.235 (August 18, 2026) made `SendMessage` reject messages too large for cross-session delivery at the start, where it used to discard them silently. Send a smaller message in that case.